**Can I get the number of dropped thinking blocks from the token counter?**

*I'd like a dashboard of how much reasoning my Claude Fable 5.1 conversations lose, and I'd love to build it on the free endpoint.*

The free endpoint can't supply that number. On the Claude API, dropped thinking blocks are reported in `input_transformations`, a top-level response array with one entry per affected block. `/v1/messages/count_tokens` does not return that array.

It does run the preserved-thinking check, which confirms that the conversation before each replayed thinking block is unchanged. In `error` mode its 400s therefore tell you whether anything is broken and where. To learn how many blocks were dropped, you need a billed `/v1/messages` replay in `drop_block` mode, where you can read the `input_transformations` entries.